Members of a community garden use an assistant that orders seeds through a slow supplier system. The developer built an outbox: anything typed while an order is pending gets parked and delivered after the supplier replies. Gardeners complain that simple questions take minutes.

The outbox made sense for sessions without async tools. With async tools in Claude Managed Agents (beta), the agent can respond to messages while its tool calls run, so a client that delayed messages at `requires_action` should now just send them. The setting is turned on at session creation, here in Python:

```python
session = client.beta.sessions.create(
    agent=agent.id,
    environment_id=environment.id,
    async_tools={"type": "enabled"},
)
```

A `user.message` sent during an open call can get an `agent.message` reply before the call's result arrives. Other event orders are also correct, so the app shouldn't rely on the reply coming first.